The `thinking` configuration in a Claude API request governs the model's reasoning, and not every model accepts every form of it. Some current Claude models reject a disabled or budgeted `thinking` configuration with a 400 error. Switching thinking off to save tokens is therefore risky until the target model's supported thinking and effort settings have been checked. The effort parameter is the intended way to shorten reasoning.